Who writes the code that keeps Claude working through a task? If your team does, because it wants a custom agent loop and detailed control over it, the tool is direct model prompting through the Messages API. If your team would rather configure a harness that already exists and runs on managed infrastructure, Anthropic's other offering fits. That one is Claude Managed Agents, which is in beta.